Only a stop reason of `"end_turn"` should lead to reading the parsed object from a streamed structured response in the `anthropic` Python SDK 1.x. With any other value, the code raises an error, for instance `RuntimeError(f"No structured output: {message.stop_reason}")`, and leaves `message.parsed_output` unread. This guard is part of replacing the removed `parse(..., stream=True)` form. The message being checked comes from the streaming helper, which takes the same output types, such as a Pydantic class `Order`:

```python
with client.messages.stream(..., output_format=Order) as stream:
    message = stream.get_final_message()
```